**Two IDs in play after a running result: which is which?**

*I answered `run_tests` (`toolu_01`) with `status: "running"`, and the reply from `claude-opus-5-6` had a new ID. Did it call my tool again?*

Check the name. With async tools on the Messages API, a reply at this point can combine a short text with a call to the wait tool:

```json
{ "role": "assistant", "content": [
  { "type": "text", "text": "The tests are running." },
  { "type": "tool_use", "id": "toolu_02", "name": "wait", "input": {} }
] }
```

`toolu_02` identifies the `wait` call, whose input is an empty object, and `toolu_01` still identifies the slow call. Leave `wait` unanswered until the tests finish. The reply from `claude-opus-5-6` can also take other forms: calling other tools, or ending its turn with no tool call.